**Q: Fresh VM, nothing installed. Checklist for hosting a Claude Platform MCP tunnel with Compose?**

MCP tunnels are in research preview on Claude Platform. For the host itself, you need the following:

- **Software:** Docker and Docker Compose. If you provision manually, without programmatic access, add `openssl` version 1.1.1 or later.
- **Outbound network:** TCP 443 to `api.anthropic.com`, plus port 7844 to the tunnel edge over both TCP and UDP.
- **Something to route to:** at least one MCP server that is running and that the host can reach at the address you list under `routes` in the proxy configuration.

The UDP half of 7844 is part of the requirement, so check that rule explicitly. When you have no MCP server yet, a minimal sample server can stand in for testing.